**Q: QA filed a bug: our Claude Opus 5.6 agent's opening plan shows up in the UI, but detailed status reports never do. We filter responses to `type == "text"`. Is the model just not writing them?**

Your filter may be hiding them. Claude Opus 5.6 delivers its plan and most short updates in `text` blocks, so those reach your UI. An update that runs past a sentence or two travels in a progress-update `thinking` block instead. A text-only filter discards that block, and by default the block is empty anyway.

Loosening the filter is only half the fix. Also send `thinking: {"type": "adaptive", "display": "updates"}` with the `thinking-display-updates-2026-08-18` beta, which puts a summary of the update in each progress-update block. Then render `text` blocks and any `thinking` block containing text.